**Q: I keep seeing `/legal-hold` mentioned for the Claude legal plugins. What does it actually do?**

It is a skill in the Litigation Counsel plugin (`litigation-legal`), which lives in Anthropic's GitHub repository anthropics/claude-for-legal. The skill issues, refreshes, releases or reports on legal holds, the notices that tell people in a company to preserve material relevant to a dispute. It drafts the hold notice as a .docx file, updates the `legal_hold` fields in `_log.yaml` (the plugin's matter log), and calendars the next refresh. Its description says to use it when a user says "issue a hold", "refresh hold" or "release hold", or asks for a portfolio-wide hold status report.